The maintainer of a greenhouse monitoring dashboard on EC2 has fetched a signed identity token from AWS STS and stored it in `$JWT`. She wants to trade it for Claude API access by hand and see what comes back.

That trade is the token exchange of Workload Identity Federation: a JSON POST to the Claude API's OAuth token endpoint.

```bash
curl -sS https://api.anthropic.com/v1/oauth/token \
  -H "content-type: application/json" \
  -d @- <<JSON
{
  "grant_type": "urn:ietf:params:oauth:grant-type:jwt-bearer",
  "assertion": "$JWT",
  "federation_rule_id": "fdrl_...",
  "organization_id": "00000000-0000-0000-0000-000000000000",
  "service_account_id": "svac_...",
  "workspace_id": "wrkspc_..."
}
JSON
```

The JWT goes in `assertion`, and `grant_type` is the fixed `jwt-bearer` URN shown. She replaces the placeholders with her own IDs: the federation rule begins with `fdrl_`, the organization is a UUID, the service account begins with `svac_`, and the workspace begins with `wrkspc_`. A successful exchange returns an `access_token` starting with `sk-ant-oat01-`, along with `expires_in`, measured in seconds.